Claude Sonnet 4.5 was the model that Anthropic named for immediate debugging in its article "Fix software bugs faster with Claude," published October 28, 2025, which called it "our most intelligent model yet." The article advised developers to visit Claude.ai, Anthropic's free web interface, and paste an error message to receive instant analysis from Claude Sonnet 4.5. It added that describing the bug would return actionable insights in seconds.